**Can I manage a Claude agent that runs on Amazon Bedrock with Terraform, and what's the minimum I have to fill in?**

Yes. The Anthropic Terraform provider, installed from the source address `anthropics/anthropic` and currently in public beta, has a resource called `anthropic_beta_bedrock_agent`. It manages a Claude Managed Agents `agent` on Amazon Bedrock. Three arguments are required: `execution_identity` (an IAM role), `model` (a Bedrock inference profile ID) and `name` (a human-readable name for the agent).

```terraform
resource "anthropic_beta_bedrock_agent" "example_beta_bedrock_agent" {
  execution_identity = {
    aws_role = { role_arn = "arn:aws:iam::111122223333:role/ExampleAgentRole" }
  }
  model = { id = "us.anthropic.claude-sonnet-5-5" }
  name  = "My First Agent"
}
```

Since the provider is beta pre-release software, later releases may include breaking changes that require updates to your configuration.